# Decision guide: which reviewer log lines deserve an alert

The Claude Cookbook's `scheduled_review.py` (Python Claude Agent SDK) reports each scheduled review through marker lines. Its crontab entry wraps the script in `flock -n -E 99` and appends `REVIEW-RUN-EXIT: <code>` for any non-zero exit. Exit codes alone are not enough for alerting, because some lines that need attention come with exit 0.

| Line | Exit code | Decision |
|---|---|---|
| `VERDICT: ok` | 0 | No alert |
| `VERDICT: concerns` | 0 | Alert |
| `REVIEW-RUN-COMPLETE: cold` or `: resumed` | 0 | No alert, the cycle closed |
| `RESUME-LINK ...` | 0 | Threshold `recalled_findings` |
| `RESUME-LINK-BROKEN ...` | 0 | Alert |
| `REVIEW-RUN-INCOMPLETE ...` | 1 | Alert |
| `REVIEW-RUN-INCOMPLETE stage=usage ...` | 2 | Alert, fix the invocation |
| `REVIEW-RUN-EXIT: 99` | n/a | No alert for a single skip |

**Continuity.** Each resumed run prints `RESUME-LINK`. A steady `recalled_findings` count with `same_session=True` shows that the earlier findings carried over. Gradual collapse of that count triggers no marker, so your own alerting needs a threshold. `RESUME-LINK-BROKEN` fires when the session was lost, the echo was lost or recall reached zero, and a new baseline is already saved by then.

**Failures.** `REVIEW-RUN-INCOMPLETE` most often reports an exceeded bound, which keeps the session file and calls for a config change. A failed run never prints a verdict.

**Skips.** Code 99 means the previous run still held the lock. Repeated skips mean that runs take longer than the schedule allows. On macOS, `flock` has to be installed, for example from Homebrew, while Linux has it in util-linux.

**Silence.** Alert on any `REVIEW-RUN-EXIT` code other than 99, and on a missing completion line that no 99 skip explains.

Markers only ever begin a line, so anchor every pattern:

```bash
grep '^RESUME-LINK-BROKEN' /srv/reviewer/review.log
```